An observability engineer built a dashboard for Claude Code usage and set what looked like the master switch to `1` in the admin console's JSON. Her collector has received nothing.

The JSON on the Enterprise Admin Console's **Claude Code** page can't turn OpenTelemetry export on. In its `env` block, Claude Code applies `CLAUDE_CODE_ENABLE_TELEMETRY` and the `OTEL_LOG_` variables only when the value is `0` or `false`. From this JSON they can turn OpenTelemetry, or some of its logging, off, and nothing more. Her `1` was therefore not applied.

To start the export, she goes to the console's **Telemetry & updates** page and fills in **OTLP endpoint**. That field and the other OTLP fields make Claude Code send OpenTelemetry data to her collector. The `OTEL_LOG_` variables in the JSON remain useful afterward if she wants some of the logging off.